**Design note: a flat table for Claude token usage rows**

This note maps rows from the Claude API's beta endpoint Get Token Usage By Dimension (`GET /v1/organizations/analytics/usage`) onto a reporting table.

**Dimension columns** come from each row's `group` object. In alphabetical order its fields are `actor`, `actor_type`, `agent_id`, `api_key_id`, `claude_project_id`, `claude_tag_category`, `claude_tag_user_id`, `context_window`, `deployment_id`, `environment_id`, `inference_geo`, `model`, `organization_id`, `product`, `rbac_group_id`, `service_tier`, `session_id`, `slack_channel_id`, `speed`, `tags`, `user_profile_id` and `workspace_id`. Columns should allow nulls: `workspace_id`, for instance, is populated only when it is in the `group_by[]` parameter.

**`actor` needs flattening.** A user actor has `type: "user_actor"` along with `user_id` (a `user_...` ID), `name`, `email_address` and the boolean `deleted`, so it expands to five columns. `tags` is nested as well, with values held under a namespace.

**Metric columns** come from `usage`:

- `uncached_input_tokens`
- `cache_read_input_tokens`
- `cache_creation.ephemeral_1h_input_tokens`
- `cache_creation.ephemeral_5m_input_tokens`
- `output_tokens`
- `total_tokens`
- `requests`, which can be null
- `server_tool_use.web_search_requests`

**Avoid double counting.** `total_tokens` already spans every token type, so a query must not add it to its components. A useful test fixture is a row with 1,284,500 uncached input tokens, 3,200,000 cache-read tokens, no cache-creation tokens and 891,000 output tokens, whose `total_tokens` is 5,375,500. Rows grouped by `rbac_group_id` (team) overlap, because a user in several groups contributes full usage to each one. The true organization total comes from the same query without `group_by[]`.